Reading Anthropic's team results as evidence about many agents working in parallel would mislead, because the lead usually did the job alone. A Claude Opus 5.5 lead on the Claude API delegated in only 5 of 300 DRACO attempts and 13 of 1,479 Humanity's Last Exam attempts, and never across 280 physics attempts, counting runs without the urgency sentence and elapsed-time clock. What the numbers mainly capture is that lead under the team's own instructions and tools. This is the team configuration, in which a tool starts same-model helpers with no cap on their number.